The server log of the Chat SDK × Claude Managed Agents quickstart carries three kinds of information: event types, tool names and session IDs. It never carries message content. The quickstart's production notes advise developers who add logging to keep it that way, and to give the log sink a retention policy.